**Troubleshooting: `New` or `Update` is undefined on a beta organization service in the Anthropic Go SDK**

**Symptom.** Go code written against anthropic-sdk-go fails to compile on calls such as these:

```go
client.Beta.Organization.SpendLimits.New(ctx, params)   // no such method
client.Beta.Organization.RBACRoles.Update(ctx, id, body) // no such method
```

**Cause.** The beta services under `client.Beta.Organization` do not all offer the same set of methods. A pattern that works for RBAC (role-based access control) groups does not carry over to spend limits or to roles.

**For spend limits,** the methods are `Get`, `List`, `Delete` and `Set`. Replace `New` or `Update` with `Set`, which sends POST /v1/organizations/spend_limits:

```go
// params is an anthropic.BetaOrganizationSpendLimitSetParams
limit, err := client.Beta.Organization.SpendLimits.Set(ctx, params) // *anthropic.BetaSpendLimit
```

**For roles,** no replacement exists in the `RBACRoles` service, which has no method to create, update or delete a role. It reads them. `RBACRoles.Get(ctx, rbacRoleID)` sends GET /v1/organizations/rbac_roles/{rbac_role_id} and returns `*anthropic.BetaRBACRole`. `RBACRoles.List(ctx, query)` takes `anthropic.BetaOrganizationRBACRoleListParams`, sends GET /v1/organizations/rbac_roles, and returns `*pagination.PageCursor[anthropic.BetaRBACRole]`.

**If a group was the intended target,** switch to `RBACGroups`, where both names exist. `RBACGroups.New(ctx, body)` accepts `anthropic.BetaOrganizationRBACGroupNewParams` and creates a group through POST /v1/organizations/rbac_groups. `RBACGroups.Update(ctx, rbacGroupID, body)` accepts `anthropic.BetaOrganizationRBACGroupUpdateParams` and changes a group through POST /v1/organizations/rbac_groups/{rbac_group_id}. Each of the two returns `(*anthropic.BetaRBACGroup, error)`.